Before Claude can audit a product for existing uses of a design pattern, it needs the designer's materials in one place: the design system's Figma export, screenshots of known surfaces, the product sitemap. Claude reads those files and saves the finished pattern consistency audit back to the same location. In Claude Cowork, that location is the working folder, which the user selects in the chat bar.